The build/evaluate wrapper loop in anthropics/cwc-long-running-agents, a script that alternates builder sessions with evaluator reviews, has three exit conditions in the README. It should end when the contract file (`test-results.json`) has nothing left failing, when a cycle makes no changes, or when a budget is hit. An operator can also stop it early by creating a file:

```bash
touch AGENT_STOP
```